**How does Auto decide between Haiku, Sonnet and Opus? I often open with "hi" before asking anything, so I'm curious what happens then.**

Auto, the beta model router for Enterprise plan organizations in unified Claude, goes by how demanding the task looks. Among Haiku 5.5, Sonnet 5.5, and Opus 5.5, simpler tasks tend to land on smaller models and more complex ones on larger models.

An opening like "hi" contains no task yet, and a chat that begins that way usually starts on Sonnet 5.5. There is also a fallback for cases where Auto can't match a task: the chat then runs on your own default model as a member.